A project lead manages two programs at once: a small molecule drug that has not yet been approved and a biologic that is already on the market. He wants a single regulatory reference inside Claude that is useful for both, and he worries that a tool might cover only one stage or one product type. The Cortellis CMC Intelligence MCP, a connector listed in the Claude marketplace and powered by Clarivate, draws on global regulatory CMC content that covers both pre-approval and post-approval requirements. That content also spans both small molecule and biologic drug products. His unapproved small molecule falls under the pre-approval requirements, and his marketed biologic falls under the post-approval ones, so both programs sit within the connector's stated coverage.